Gareth caps each account on his shared compute server at two simultaneous logins. An analyst connects from Claude Desktop on a Windows laptop, opens a terminal, and runs into the cap, though she believes that she logged in once.

One SSH remote session uses several sign-ins. With the OpenSSH client, a Windows device running Claude Desktop signs in at least twice each time it connects or reconnects, and once more for each terminal. If the host itself runs Windows, it needs at least one more sign-in each time.

These sign-ins stay open together, so any per-user login limit on the host has to leave room for them. The analyst's connection with one terminal needs at least three sign-ins, or at least four on a Windows host, and Gareth raises the limit to fit.